# Pre-launch checklist: credentials for a Compliance API client

Work through these checks before you ship a client for Anthropic's Compliance API. Each one concerns how the API treats the credential on a request.

- [ ] **The key is one of the two accepted types.** These are the Compliance Access Key (`sk-ant-api01-...`) and the Console Admin API key (`sk-ant-admin01-...`). A Developer API key (`sk-ant-api03-...`) does not work. Sending one, or sending no key, yields 404 `not_found_error` with the message `Not found`.

- [ ] **The two exceptions are handled.** The organization settings endpoint, `GET /v1/compliance/organizations/{organization_id}/settings`, and the Security posture endpoint, `GET /v1/compliance/organizations/{organization_id}/security_posture`, answer a missing or unaccepted credential with 401 `authentication_error`. A bare `Not found` from the Security posture endpoint therefore has other causes.

- [ ] **A 401 has its own handler.** When a key of an accepted type does not authenticate, every endpoint returns 401 Unauthorized, not the bare 404. The key is unrecognized, deactivated or expired, so re-enable or replace it before resending.

- [ ] **Flagged message reads use their own credential.** They take an access token for flagged messages in place of an API key.

- [ ] **Cloud platform deployments use platform credentials.** On Claude Models on Google Cloud (Anthropic managed) and on Claude Platform on AWS, send the platform's credentials instead of a key.

- [ ] **Transparency log calls do not blame the key by default.** On those endpoints, a valid key can receive a bare `Not found` because there is no log that this key can read.